**PARTICIPANT_VIDEO_ON and PARTICIPANT_VIDEO_OFF in Zoom RTMS**

`PARTICIPANT_VIDEO_ON` (8) and `PARTICIPANT_VIDEO_OFF` (9) are Zoom RTMS events that tell a client which participants currently have camera streams it can subscribe to. The March 2026 notes in the manual WebSocket example of the partner-built Zoom plugin (anthropics/knowledge-work-plugins) described them as new. The example handles them as event types inside `EVENT_UPDATE` messages and records, per stream, the users whose video is on:

```javascript
case 8:  // PARTICIPANT_VIDEO_ON
  for (const participant of participants) {
    const set = activeVideoUsers.get(streamId) || new Set();
    set.add(participant.user_id);
    activeVideoUsers.set(streamId, set);
  }
  break;
```